One location found by Claude may need to be used on different targets, such as the uploaded image, a full-resolution scan, or a screen. Ask the Claude API for absolute pixel positions, then divide them in your own code by the resized dimensions Claude processed. Multiplying the resulting fractions by a target's width and height gives the position on that target. These reusable fractions in [0, 1] are called relative coordinates.